**Q: Am I right that Claude can go through many Fullstory replays at once rather than one per conversation?**

Yes. The Fullstory listing on the Claude marketplace lists "Review sessions at scale" among the things Claude can do with the connector. According to the listing, sessions load as compact structured data, and because of that Claude can read dozens of replays in 1 run. The stated purpose of such a review is to surface why users gave up. If many visitors abandon the same flow, for example, Claude can read a batch of their replays together and look for the reasons.